# Chat transcript: a new engineer asks an admin for Claude access

**Mei:** I need my script to send requests to Claude. Should I ask you for an Admin API key?

**Daniel (organization admin):** That's the wrong kind. Claude Platform has two kinds of API key. An Admin API key manages the organization, and a Developer API key calls Claude. Your script needs a Developer API key. Are you calling the Claude API directly, or going through a cloud platform?

**Mei:** Directly. Does it matter?

**Daniel:** Yes. The Claude Console steps cover the Claude API. Anyone using Claude through a cloud platform follows that platform's authentication steps instead. Since you're direct, sign in to the Console at platform.claude.com, open the API keys page at `platform.claude.com/keys/api-keys`, and click **Create key**. People without an account create one first.

**Mei:** I'm on the page, but **Create key** is disabled.

**Daniel:** A missing or disabled button has two possible explanations. Your role might not allow key creation, or an organization admin might have turned key creation off. We haven't turned it off, so it's your role. You need one that's allowed to create keys. Let me sort that out.

**Mei:** The button works now. The dialog is offering me other ways to connect, though, and I just want the key.

**Daniel:** Click **Somewhere else**. After that you name the key and choose three settings: **Expires** for how long it lasts, **Linked account** for who it acts as, and **Scope** for the workspace it works in.

**Mei:** Found them, thanks.